Events of Special Interest is section 8.3.8 of the clinical protocol template in Anthropic's clinical-trial-protocol skill, completed only if applicable. It describes other events that merit reporting to the sponsor, study leadership, the Institutional Review Board (IRB) and regulatory agencies; secondary malignancies, often captured in oncology trials, are the example given. It also takes in reportable events not already included under earlier headings, such as cardiovascular and death events, medical device incidents (including malfunctions), laboratory test abnormalities and study intervention overdose.